To see all of Claude's answers when background work adds turns to a `claude -p` run (Claude Code's non-interactive mode), two JSON fields have to be read. Answers from previous turns are in `earlier_results`, which exists on Claude Code v2.1.353 or later and only when Claude answered earlier, while the final text is in `result`. Piping the output to the jq tool prints them in that order:

```bash
claude -p "Run the test suite in the background and report the result" \
  --allowedTools "Bash" \
  --output-format json \
 | jq -r '.earlier_results[]?, .result'
```